**Our logs show Claude API errors ending in `(clear_at: 'next_user_message')`. Some paths stop at the message index and one goes deeper. What's the pattern?**

That suffix marks content that a turn-scoped system message can't carry. Turn-scoped messages are the Messages API beta (`mid-conversation-system-clear-at-2026-08-21`) for system text that stops rendering after the next user message. Three errors end that way:

```text
messages.3: a turn-scoped system message supports text blocks only (clear_at: 'next_user_message')
messages.3: output_config is not permitted on a turn-scoped system message (clear_at: 'next_user_message')
messages.3.content.0: cache_control is not permitted on a turn-scoped system message (clear_at: 'next_user_message')
```

The first two are message-level, so the path is like `messages.3`. The `cache_control` error points to the offending block, as in `messages.3.content.0`. Move tool changes and `output_config` to a separate system message without `clear_at`, and move the cache breakpoint to the preceding user turn's last block.